**Sizing memo: how many agents does the catalog cleanup need? (Claude Managed Agents, beta)**

**Request.** The catalog team proposed one stored agent for each of 12 product categories, grouped under three regional leads that report to a top coordinator. A coordinator is the agent that delegates inside a multiagent session, and its roster is `subagents.predefined_agents` in a `multiagent_20261001` block (Amazon Bedrock takes only the older `coordinator` type).

**Finding 1: the regional leads cannot be rostered.** Each lead would need `multiagent` set in order to delegate onward. Managed Agents allows a single level of delegation, and saving a coordinator whose roster includes such an agent ends in a validation error, on create and on update alike. Writing the leads in the `coordinator` form does not avoid the check, and the platform does not quietly collapse the tree.

**Finding 2: twelve category agents are unnecessary.** They would fit, because a roster takes up to 20 unique agents. That number counts distinct agents and not running instances, so one stored cleanup agent can be spawned many times. A separate limit allows 25 child threads per session, idle ones included, where a thread is an agent's isolated conversation.

**Recommendation.** Use one coordinator with this roster:

```python
"predefined_agents": [cleaner.id, {"type": "self"}]
```

The `cleaner` handles ordinary categories in multiple copies. The `self` entry, of which a roster has at most one, lets the coordinator give harder categories to copies of itself.

**Engineering effort.** No dispatch code is required. The coordinator's thread is given `list_agents` to see who is on the roster and `send_to_agent` to task or message a member.